Consider a coding agent on Claude Opus 4.7 that is expected to work for more than half an hour and to draw on millions of tokens. Since April 16, 2026, there has been an effort setting tuned for that kind of long-running agentic or coding job. It goes beyond `high`, stops short of `max`, and can be selected without a beta header. Its name is `xhigh`.